# Architecture decision record: a frozen prompt for a multi-model Claude agent

**Status.** Accepted.

**Context.** Our agent calls the Claude API, replays `thinking` blocks, and routes turns among Claude Sonnet 5.5, Claude Opus 5.5 and Claude Fable 5.1. The prefix check invalidates a replayed block when `system`, `tools` or earlier messages differ from what its signature recorded.

**Options rejected.**

- *A prompt that tracks the route*, such as a fallback banner left in `system` or a tool list picked by which model answered last. Fable 5.1 would receive blocks minted under other text, and its first turn afterward would report `system_rerendered`, `tool_set_changed` or `tool_schema_changed`. On a downgrade, the older model's turn in between reports only the model drop, so the fault surfaces late.
- *A fixed prompt and tool set per model.* This breaks the check whenever one model that runs it reads blocks from another that runs it, as Opus 5.5 does with Sonnet 5.5's blocks.

**Decision.**

1. Any two models where one checks the other's blocks receive the same `system` and `tools`. Another model may keep its own if they never change across its turns.
2. Per-model instructions and other mid-conversation changes are appended:

```json
{"role": "system", "content": "These instructions replace the last model's: review the plan before editing."}
```

3. For routes that switch inside a tool loop, where Sonnet 5.5 can ignore such a message, each model's instructions sit in the shared `system` under a label.

**Consequence for error handling.** A 400 whose text names a `thinking` field comes from request validation and is not a binding failure. We answer it by keeping the same `messages` and choosing a `thinking` setting and message shapes that every model in the route accepts.